`slack_channel_id`, inside `error.details`, holds the ID of the new Slack channel whenever the Claude Tag API returns a channel setup error, meaning that the channel was set up but its settings weren't applied. An example value is `slch_011CZkZmRt4vNq8sHbYw2KdX`. Don't rely on the ID when the code is `slack_channel_set_up_settings_conflict` (status `409`), since the overlapping change might have removed or replaced the channel. The API is in beta, for Claude Enterprise organizations only.